**I'm new to this. My cheap first-pass model is Claude Haiku 5.5, and I escalate hard turns to something bigger. Which targets can actually use what Haiku already thought?**

Six other models read the `thinking` blocks that Claude Haiku 5.5 produces: Claude Opus 5.5, Claude Sonnet 5.5, Claude Fable 5.2, Claude Mythos 5.2, Claude Opus 5.6 and Claude Sonnet 5.6. No other model does, so being larger is not enough; Claude Fable 5.1 and Claude Opus 5, for instance, are not on the list. Model switches work the same way on every platform that offers both models, Amazon Bedrock and Microsoft Foundry included. Pick your escalation target from those six if the replayed reasoning should be used.